Yuki, a platform engineer, has just given her agent a team of helpers and wonders who responds when a helper, rather than the lead, asks to run one of her tools. She is on Part 2 of Anthropic's "Ship Your First Managed Agent" workshop, which adds an incident commander and investigators on Claude Managed Agents.

The workshop's `AGENTS.md` says custom tools run on the local machine, in the function `handle_tool()`. When a sub-agent makes a custom tool call, the call arrives on the session stream with `session_thread_id` set. The instruction to the coding agent is short: "answer it like any other." A call from an investigator is therefore handled the same way as a call from the commander, on Yuki's machine in `handle_tool()`.